Framing is a prompting technique for avoiding default outputs when Claude designs course materials. It means describing the design goal specifically rather than naming only the file type. Instead of "create a LaTeX document," an instructor says "design this like a premium calculus textbook from a major publisher" or "match the visual sophistication of Stewart's Calculus." Both phrasings give Claude a concrete standard of design to aim for.